**Q: I heard Crosby got its lawyers using Claude Code by hooking it into the tools they already had, rather than moving them somewhere new. Is that accurate?**

That's accurate. "The Claude Code guide for startups," dated August 20, 2026, says Crosby didn't bring lawyers to Claude Code but brought Claude Code to the lawyers, connecting it to the tools and operating systems they were familiar with and worked in every day. Ryan Daniels, Crosby's co-founder and CEO, described the effect this way: "Claude Code changed what it meant to be a lawyer at Crosby. The lawyers have the best product insights, because they are the users." The guide presents Crosby's approach under "Create connections," one of its mechanisms for letting non-technical employees contribute.